Tool Calls is a field in each task entry of the evaluation report produced by the Claude Cookbook "Tool evaluation" recipe (Python, September 2025). Its value is JSON keyed by tool name. Under each name, `count` gives the number of calls the agent made to that tool and `durations` lists one timing per call. The photon energy task in the sample report used the calculator once, so its field holds a single duration:

```json
{"calculator": {"count": 1, "durations": [8.845329284667969e-05]}}
```